**Leaving the method to Claude**

To let Claude decide how to solve a problem, tell it the aim, the limit and the definition of success, then ask how it proceeded. Take a genetic screen on the formation of primary cilia (antenna-like cell structures) in human cells. The limit is that cost allows only 15 genes. Success means the genes matter and at least some are new to the field. The phrase "however you think best" hands over the method, and "tell me how you went about it" requests the explanation. Claude Academy's beta course AI Fluency for Scientists calls this giving Claude the outcome.